**Q: What exactly is a "billing account" in Claude for government? I assumed every organization had its own wallet.**

Not necessarily. A billing account in Claude for government is a funding pool, and it pays for one or more organizations in your tenant, so several organizations may be spending from the same pool. When people in your organization are on self-managed seat tiers, their usage draws directly from that account's balance. Credit is added to the account by Anthropic, and your tenant administrators are the ones who arrange that funding with Anthropic. If your organization is the only one on the account, the pool pays for you alone. If others are on it too, the balance is shared among all of you.